On Tuesday morning an accountant gets a message from IT: the old gateway token has expired, and here is a new one. She opens the Claude add-in in Excel and wonders how to swap it in.

The way to change credentials in the Claude Office add-in is to log out and sign in again. She selects More options, then Logout, and enters the new token when she signs in. The same steps apply when IT provides a new URL, and they hold for LLM gateway, Amazon Bedrock, Vertex AI and Foundry direct connections alike.

Before confirming, she should know the cost: logging out deletes saved Claude for Outlook conversations and writing style data, and they can't be recovered. If her organization runs a bootstrap endpoint, IT can change an LLM gateway token through it with no log-out.